**Logging how a streamed reply ended (Python)**

*I print Claude's replies as they stream and would love a log line saying whether each one finished or hit the token cap. What's the code in the Anthropic Python SDK?*

Watch for the `message_delta` event, the only streaming event that provides `stop_reason`, the field that says why Claude stopped. Read it from `event.delta.stop_reason`, and confirm that it's set before using it:

```python
client = anthropic.Anthropic()

with client.messages.stream(
    model="claude-opus-5-6",
    max_tokens=1024,
    messages=[{"role": "user", "content": "Explain recursion."}],
) as stream:
    for event in stream:
        if event.type == "message_delta":
            stop_reason = event.delta.stop_reason
            if stop_reason:
                print(f"Reply ended with: {stop_reason}")
```

A value of `end_turn` means that Claude completed its reply naturally, and `max_tokens` means that the reply reached your limit, here 1024 tokens.